The Harness MCP Server, which connects AI agents to the Harness platform, has two deployment details stated in its Claude marketplace listing. It supports local usage over stdio (standard input and output), and it can be bundled as an MCPB extension based on Node. The listing presents the MCPB bundling as a possibility, saying the server "can be bundled" that way.